**How do you know the startup succeeded?**

Once `docker compose up --build -d` has been run for self-hosted Claude Managed Agents, check two places. Follow the log with `docker compose logs -f cma-server` until a line contains `msg="cma-server listening"`, then press Ctrl+C. Next, query the server over HTTP and look for `"status":"ready"`. Seeing `"status":"degraded"` briefly is normal, because first checks take a few seconds. Troubleshoot if it never clears or if the answer is `"status":"not_ready"`. The endpoint that gives these answers is `/cma-server/readyz`, at `http://127.0.0.1:8400`.